**A handoff conversation about a Compose server that needs more room**

Two operators of a self-hosted Claude Managed Agents stack on Docker Compose discuss a change.

**Ines:** Our longest sessions are getting close to the event read limit, the most bytes of a thread's events that the server reads into memory. Why is it only 512 MiB?

**Tobias:** The `cma-server` container ships with no memory limit, and 512 MiB is the read limit that results.

**Ines:** Then I'll put a bigger number in `limits.max_event_read_bytes`.

**Tobias:** That alone can run the server out of memory. Give `cma-server` a memory limit in `docker-compose.yml`, at least 6 GiB. Six gets you a 1 GiB read limit, and ten gets you 2 GiB.

**Ines:** Can I recreate the container right now?

**Tobias:** Hold off until sessions are idle and their sandboxes have stopped. Otherwise you interrupt sessions and may lose unsaved memories.

**Ines:** My shell has a `CMA_` variable exported and a proxy configured.

**Tobias:** Use a clean terminal: nothing starting with `ANTHROPIC_`, `CMA_`, or `SSL_CERT_`, and no proxy variables. Keep the same `COMPOSE_FILE` value or `-f` options that brought the stack up. Then:

```bash
docker compose up -d --force-recreate cma-server
```

Afterward, `docker compose ps cma-server` has to show `healthy`.

**Ines:** What if I later want to lower the limits on a small test host?

**Tobias:** `limits.max_event_read_bytes` and `limits.max_model_request_bytes` can each end a very long or large session permanently. Whenever you move one off its default, stay at 1 MiB or above.